Stopping a colleague's recurring agent runs on self-hosted Claude Managed Agents is something an administrator can do, since administrators may pause or archive anyone's scheduled deployment and may read it too. Getting a paused one going again is another matter. Unpausing, along with changing the scheduled deployment or starting a manual run, is reserved for whoever created it.